Token cost in the legacy Claude Enterprise cost report can be broken into five kinds: `uncached_input_tokens`, `output_tokens`, `cache_read_input_tokens`, and two cache creation kinds, `cache_creation.ephemeral_5m_input_tokens` and `cache_creation.ephemeral_1h_input_tokens`. Two conditions must hold for a row to show one of them: `group_by[]=token_type` and `cost_type=tokens`. Where either is unmet, the value is null. The field carrying the label is `token_type`, returned by `GET /v1/organizations/analytics/cost_report` to Claude Enterprise organizations using a `read:analytics` key.